Ahmed does sales research, and during the guided demo in Anthropic's agent-sdk-workshop repository he kept wishing the company briefings were written differently. The demo gave him three booleans to flip, and none of them touched the agent's instructions.

In the guided demo, the system prompt, meaning the standing instructions given to the agent, was locked inside `agent.py`. The `00-warmup` breakout hands it over. There the prompt is a setting named `SYSTEM_PROMPT`, and rewriting it is one of the suggested exercises. Ahmed can word it however he likes, for instance asking for shorter briefings with the points he cares about first.

After editing `SYSTEM_PROMPT`, he runs the agent again with `./workshop breakout 00-warmup`. The task and the companies match the guided demo, so he can compare the new briefings against ones he has already read.